**Two Cowork setups with no device policy for Claude Code**

An MDM policy or managed settings file on a user's device doesn't reach Claude Code in two kinds of Cowork session in the Claude Desktop app. The first kind is the remote session, which is hosted on an Anthropic-managed VM. The second is a session isolated in a virtual machine that contains neither the device's MDM policy nor its managed settings file. That full VM sandbox is used when the organization's Claude Desktop managed configuration sets `requireCoworkFullVmSandbox`.